Marisol runs IT for a publishing group whose regional organizations sit under one parent organization. The group is moving to Centralized Management, and she has been emailing each region to ask whether it has approved the setup yet.

The Claude Compliance API activity feed already records those changes. Each time an organization's approval of its parent organization's Centralized Management setup changes, or its administrators are reminded to approve, the feed logs an activity of type `parent_organization_centralized_management_organization_updated`. Its `parent_organization_id` names the parent organization running the setup, for example "parent_org_01HX...".

She can request only these events with the `activity_types[]` filter:

```
GET /v1/compliance/activities?activity_types[]=parent_organization_centralized_management_organization_updated
```

A page can hold fewer than `limit` activities while `has_more` is `true`, so Marisol keeps paging until `has_more` is `false`.